**Does the API version affect whether `top_k` or `top_p` gets rejected by Claude Sonnet 5.6? Our shared config always includes them.**

Yes. Claude Sonnet 5.6 returns a 400 error whenever the request body contains any of the sampling parameters `temperature`, `top_p` or `top_k`, even when the value equals the default. API versions earlier than `2026-10-21` are more lenient: they return the error only for a non-default value, or when `temperature` and `top_p` appear together.

The fix is to strip all three keys from the config for requests to `claude-sonnet-5-6`, and to describe the behavior that you want in the prompt. This change applies to code moving from Claude Sonnet 4.6, Sonnet 4.5, Sonnet 4 or Haiku 4.5.